`study-plan.yaml` is the file that the study-plan skill of Anthropic's claude-for-legal Law Student plugin writes, at `~/.claude/plugins/config/claude-for-legal/law-student/study-plan.yaml`. Its template opens with these example values:

```yaml
plan_type: bar  # or law-school-exam or semester
exam_date: 2026-07-28
jurisdiction: CA
exam_format: state-specific  # or NextGen / UBE
created: 2026-05-08
last_updated: 2026-05-08
weeks_to_exam: 12
hours_per_week: 25
days_per_week: 6
mode: normal  # or cram
```

Four more top-level fields follow: `phases`, `subjects`, `schedule` and `session_history`.